A product manager for a language-exchange app on Claude Sonnet 5.5 reads that one storage option beat another by about 4% and wants to rewrite the backend around it. A gap that small is not a clear effect in Anthropic's prompt cache duration comparisons. Each cell on Claude Sonnet 5.5 averages only three sessions, and the 6-minute-pause figures average two. One check shows how noisy that is. With no pauses, the keep-alive approach, which sends small requests to refresh the 5-minute cache, sends nothing extra and so matches the plain 5-minute setting. Even so, the two differed by as much as 23% within a single run. The team should act on large, consistent gaps, such as the 5-minute setting costing 36% to 73% more than the 1-hour setting with 10% of turns paused, and discount differences of a few percent.